Committing to a minimum viable product (MVP) should rest on reasoning from qualitative evidence and not on faith, yet a founder who holds out for certainty fails in a different way, because certainty never arrives this early. The amount of evidence required is whatever makes the commitment a reasoned one. Anthropic's Founder's Playbook for AI-native startups takes this position under the Idea stage exit question "Do you have enough signal to justify building?"